**How much checking a Claude Code run needs**

Claude Code can be handed a task and left to work without a person watching each step. When it reports that it is done, the amount of verification owed depends on how little of the run anyone saw. A short session in which you watched the messages scroll by needs only a quick glance. An unattended run, or a job that fired in continuous integration (CI) with nobody in the loop, needs a real check. Nobody witnessed that run, so what happened has to be reconstructed after the fact. The less you watched, the more you verify.

Permission mode is a separate matter from verification. When a run goes unattended at work, keep it in auto mode rather than bypass permissions. In auto mode a classifier still reviews most actions for danger, and that safety net is worth keeping while nobody is looking. The word "most" matters, since the review does not cover every action.

The classifier's job is narrow. It flags dangerous actions, and it never judges whether the code is correct. A change with a logic error can come out of an auto mode run without any flag. Choosing auto mode therefore leaves the verification bar exactly where it was, and the bar is set by how unsupervised the run was.

Headless runs, where Claude Code works without a person interacting with the session, have two specific pieces of evidence to inspect: the JSON result and the exit code. Verify a headless run by both.